# Exercise: find four bugs in a PHP Message Batches script

The script below uses the Claude PHP SDK to submit a message batch, meaning several Claude API requests sent as one group, and then print each stop reason. `$params` holds valid message parameters. It contains four mistakes.

```php
$batch = $client->messages->batches->create(requests: [
    ['customId' => 'req-1', 'params' => $params],
]);

foreach ($client->messages->batches->results($batch->id) as $entry) {
    echo $entry->result->message->stopReason, "\n";
}
```

## Answers

1. **The ID key is misspelled.** The SDK passes `customId` along literally, and the request leaves with no `custom_id`. Write `customID` or `custom_id`.
2. **Nothing waits for the batch.** Results are read after the batch finishes. Poll `$client->messages->batches->retrieve($batch->id)` until `processingStatus === 'ended'`.
3. **`results()` does not exist.** The PHP SDK offers `resultsStream()` and no other results method.
4. **Every entry is assumed to have succeeded.** `$entry->result->type` may be `'errored'`, `'canceled'` or `'expired'` as well as `'succeeded'`. Read `$entry->result->message` once the type is confirmed as `'succeeded'`.

## Corrected script

```php
$batch = $client->messages->batches->create(requests: [
    ['customID' => 'req-1', 'params' => $params],
]);

while ($client->messages->batches->retrieve($batch->id)->processingStatus !== 'ended') {
    sleep(10); // any pause that suits the job
}

foreach ($client->messages->batches->resultsStream($batch->id) as $entry) {
    if ($entry->result->type === 'succeeded') {
        echo $entry->result->message->stopReason, "\n";
    }
}
```

## Follow-up

*What would the beta version of this script rename?* Only the path changes, to `$client->beta->messages->batches`. The names stay the same there, and a `betas:` argument is accepted in two places: on `create()` and on `resultsStream()`.